**Turn three of a conversation that was refused at turn two**

Suppose a user's second message to Claude Sonnet 5.5 is declined, and Claude Sonnet 5 (`claude-sonnet-5`) supplies the reply instead. The user then types a third message. On Claude Platform, that message should go to Claude Sonnet 5, because the rule for later turns is to stay with whichever model gave the answer and not to send the conversation back to the one that declined. A model that takes over a refused request in this way is called the fallback model.